A social media manager asks for a side-profile version of her brand's avatar, and the result looks like a slightly different person. QuickDesign's UGC video pipeline, part of the anthropics/claude-plugins-community repository, anticipates this: nano-banana-2, the image model used for reference edits, occasionally drifts the face on hard angle changes. The pipeline requires an identity check on every angle-shifted reference image, and a drifted edit should be regenerated before it is sent to Seedance 2.0 reference-to-video. For the retry, its guidance is to use edit-style wording (`Edit @Image1: ...`) and not compose-style wording, to pin identity with "Same person, same outfit, same setting, same lighting, same props.", and to state only the change. Regenerating is the cheaper step: a 2K edit costs about 24 credits, against roughly 440-520 credits for an 11-13 second video segment with audio.